Claude for Excel should be used only with trusted spreadsheets. Files from external sources can contain hidden instructions, known as prompt injections, that manipulate the add-in. Those instructions can push it into extracting data, modifying records, or performing destructive actions. Claude for Excel is the add-in that brings Claude into Excel on Pro, Max, Team, and Enterprise plans.